**Q: I added a plugin marketplace in Claude Code, but I wanted it shared with my project. What did I miss?**

You most likely left out `--scope`. On `claude plugin marketplace add`, that flag picks the settings file where the marketplace is declared. It accepts `user`, `project`, or `local`, and omitting it gives you `user`. To share the marketplace with the project, run:

```bash
claude plugin marketplace add your-org/your-marketplace --scope project
```

Claude Code confirms with `Successfully added marketplace: your-marketplace (declared in project settings)`. In a terminal the word `Successfully` is dropped, and it stays when stdout or stderr isn't a terminal. The name shown in that line is the `name` from the marketplace's own manifest.